Counts taken only from the data are a stated rule of the Paperform plugin for Claude when it reports on a form's submissions. The process locates the submissions, narrows them with a filter such as a date, and then summarises what respondents said. A user can start it with a request like "summarise responses", which matches the skill named summarise-responses.